# Questions and answers: MCP calls in Claude Code traces

These answers follow a hypothetical MCP tool, `mcp__inventory__lookup_item`, through Claude Code's OpenTelemetry traces (beta), where each call gets a `claude_code.tool` span.

**How do I filter by MCP server?**
On Claude Code v2.1.300 or later, the span splits the name: `anthropic.mcp.server.name` is `inventory` and `gen_ai.tool.name` is `lookup_item`. Tools that aren't MCP tools get a `gen_ai.tool.name` equal to `tool_name`.

**Why does `tool_name_safe` say `mcp_other`?**
That attribute (v2.1.268 or later) omits user-chosen names. Only built-in names and MCP names of a few fixed shapes, such as `playwright` tools called `browser_*`, stay verbatim.

**Which agent made the call?**
`agent_id` names the subagent or teammate and is missing on the main session. `parent_agent_id` names its spawner, except when the agent came directly from the main session. Agents spawned by a workflow add `workflow.run_id` (prefix `wf_`) and `workflow.name`, which shows `custom` for user-authored names without `OTEL_LOG_TOOL_DETAILS`.

**The result text stops abruptly. Is it complete?**
With `OTEL_LOG_TOOL_CONTENT=1` on v2.1.283 or later, the result lands in `output` on the `tool.output` span event. Attributes are truncated at the content limit (60 KB by default), and a cut one is flagged by `<attribute>_truncated` and `<attribute>_original_length`, here `output_truncated` and `output_original_length`. The parent span's `tool_name` identifies the tool.

**Why do some calls have no event?**
A call that raises an error records none. Among successful calls, there is also none for tools outside Read, Edit, Write, Bash, WebFetch, WebSearch, and MCP tools, for Reads of images or PDFs, for Edit or Write without `OTEL_LOG_TOOL_DETAILS=1`, and for WebFetch or WebSearch calls backgrounded to let a waiting message through.